**Decision guide: which part of Bing Webmaster Tools by Markifact fits the job?**

Users who want to manage Bing Webmaster Tools, or report on it, while working in Claude can find a plugin for that in the Claude marketplace under the name Bing Webmaster Tools by Markifact. It comes with a Markifact connection, which connects to api.markifact.com, and with two further components, bing-webmaster and getting-started. The two components serve different needs, as their descriptions in the marketplace listing show.

**Is the question about how the plugin works?** Then getting-started is the match. It teaches how to use the Markifact plugin to discover marketing operations and run them, how to select connections and accounts, and how to work with files. The listing recommends it for onboarding and for guidance on the plugin's workflow.

**Is the job a piece of Bing work?** Then bing-webmaster is the match. This component works in Bing Webmaster Tools through Markifact. Its listed uses include the following:

- Bing search performance, broken down by query, by page or by day
- crawl stats
- Bing keyword research
- submission of URLs and sitemaps
- blocking or unblocking URLs

**Two quick cases.** A new user who is unsure how to select an account has an onboarding question, which belongs to getting-started. A user who wants to see day-by-day Bing search performance, or who has a sitemap ready to submit, has a job that falls under bing-webmaster.